**When Anthropic's human review is off for a Workspace**

Two conditions must hold together for Anthropic's human review to be off: the Workspace's setting is `disabled`, and Anthropic's approval still stands. The setting itself is a `type` string whose available values are "disabled" and "enabled". With `efs-2026-10-01` in `betas` and the feature enabled, the Anthropic Terraform provider's `anthropic_beta_workspace` data source exposes it at `inference_data_privacy.human_review`.

```hcl
data "anthropic_beta_workspace" "ws" {
  workspace_id = var.workspace_id
  betas        = ["efs-2026-10-01"]
}

locals {
  review_setting = data.anthropic_beta_workspace.ws.inference_data_privacy.human_review
}
```